Monday morning at a veterinary clinic chain: the VM that lets Claude reach the appointment-booking server was rebooted over the weekend. The on-call developer opens a new SSH session, and `echo $TUNNEL_TOKEN` prints an empty line.

The clinic uses MCP tunnels for Claude Platform (research preview), deployed with Docker Compose. In that deployment the compose file takes `TUNNEL_TOKEN`, the tunnel's token, from the host environment and defines no fallback value. An export made during installation does not carry over, so it must be repeated after a reboot and in each fresh shell.

If the tunnel was installed with programmatic access, run this from `mcp-tunnel/`:

```bash
export TUNNEL_TOKEN=$(sudo cat data/tunnel-token)
docker compose up -d
```

If it was provisioned manually, export the token copied from the Claude Console instead:

```bash
export TUNNEL_TOKEN='eyJ...'
docker compose up -d
```